**Q: How do I tell whether my workload is a good fit for message threads on the Claude API?**

A message thread lets calls after a conversation's first send only their new messages. Check your workload for three things.

First, it should make many calls over one growing, append-only history, meaning new messages are added and nothing already sent is edited. Second, the gaps between calls must be shorter than a thread lasts. Count tool execution time and the user's pauses in those gaps. Third, there should be something heavy to leave out of each request: a long accumulated prompt, large payloads, or a slow uplink that makes uploads expensive in time.

An agent that runs many quick tool turns over a long, unedited history on a slow connection matches all three.